**Controlling thinking depth without a manual budget**

Developers who want to govern how deeply Claude Sonnet 5 thinks do so with adaptive thinking and the effort parameter, which trades intelligence against token spend. The older approach cannot be carried over, since the request below fails with a 400 error on this model:

```text
thinking: {type: "enabled", budget_tokens: N}
```

That approach is called manual extended thinking. Claude Sonnet 4.6 had it as a deprecated feature, and Claude Sonnet 5 drops it.